**Specifying the shape of a subagent's report in Claude Managed Agents**

A coordinator that assembles work from several subagents can have each one report in a defined JSON structure. The Claude Cookbook's multiagent notebook for the Claude Managed Agents beta (July 15, 2026) does this in the system prompts: the researcher's shape includes `standards`, `misconceptions` and `sources`, and the lesson writer's shape is a `days` list. Both prompts direct the result through `send_to_parent`, as in the writer's:

```
Return via send_to_parent: {"days": [{"day": 1, "objective": ..., "warm_up": ...,
"main_activity": ..., "exit_ticket": ...}, ...]}
```